**Worked example: one month under a Claude pooled budget**

Pooled budgets, introduced for Enterprise accounts in the Claude changelog entry "A team can now share one monthly budget," give a group one shared monthly amount, called the pool. This hypothetical example follows two members, Ana and Ben. Each has an individual limit, and their group's pool is the only pooled budget that either can use.

**Early in the month.** Ana uses Claude heavily and Ben uses it lightly. Every request from either of them counts against the sender's own limit and also against the pool. When the budget reaches 50%, admins with billing permissions receive an email alert.

**Ana stops.** Ana's own limit runs out while the pool still has an unspent balance. She stops anyway, because an exhausted individual limit is enough to halt a member. From inside Claude she asks for more, and her request goes to admins.

**The pool runs down.** Other members of the group keep working. Further emails reach the admins with billing permissions at 75% and at 95% of the budget.

**Ben stops.** The pool reaches 100%, which triggers the fourth alert. Ben has room left under his own limit, but he stops because every pooled budget he can use is now used up. The same route that Ana took is open to him, since anyone who hits a limit can request more within Claude.

Had Ben been able to use a second pooled budget with an amount remaining, the pooled condition would not yet have been met. It applies only when all the pools available to a member are spent.